Action restrictions let Owners on Claude's Team and Enterprise plans limit what a connected service can do across the organization. An Owner can allow Claude to search and summarize email but not send messages, or to read Google Drive files but not create or edit documents. The limits apply to everyone using the connector, and individual users can't override them. Restrictions only narrow access. Even when a write action is allowed in Claude, the person still needs the underlying permission in the source system.